Giving Claude more context about what is being done in a screen recording, and the reasons behind it, is a matter of talking while the recording runs. If the person narrates the task as they perform it, Claude receives that added explanation along with the on-screen steps. This applies to recordings made with Record a skill, the Claude Cowork feature that turns a recorded task into a repeatable skill.